After a nightly refresh of pinned plugin SHAs, a maintainer has three things to find out: which marketplace entries advanced, which were left alone and why, and where the resulting pull request is. Each question has a matching output, named `bumped`, `skipped` and `pr-url` in that order. Those three are the complete set of outputs from `bump-plugin-shas`, the bot-free maintenance action kept under `.github/actions` in `anthropics/claude-plugins-community`.